Claude Fable 5.2 and Claude Opus 5.6 both stay close to their English results on Global-MMLU, the multilingual extension of the MMLU test set. Across the 14 non-English languages Anthropic reports, Claude Fable 5.2 ranges from 98.5% of its English score in Yoruba to 99.8% in Spanish. Claude Opus 5.6 ranges from 97.2% in Yoruba to 99.6% in Spanish. The scores are zero-shot and use adaptive thinking at the `max` effort level.